The concurrency setting of a measured latency search is one total, fixed for the whole search. The search compares many latency changes (levers) to a Claude API workload on an eval, and the total is settled with the decision rules. An exception covers two levers: concurrency itself and items per request. Where either is the lever under test, the whole job is timed at production's concurrency instead.